**I added a scope to my Zoom app yesterday, yet my existing test user gets `Invalid access token, does not contain scopes`. Could it be that they have to consent again?**

Yes, that is one of two causes named by the Team Chat OAuth setup example in the Zoom plugin for Claude (anthropics/knowledge-work-plugins). The error appears when the user didn't re-consent after a scope change, which matches your situation. It also appears when scopes, the permissions an app requests, are missing on the app itself, so confirm that the ones you need are there. For the Zoom Team Chat API, the example lists `chat_message:write` and `chat_channel:read` as the typical scopes.